Consider this two-level response from Claude structured outputs, the feature that returns JSON matching a schema:

```json
{"composedA": {"a": "hello"}, "composedB": {"b": "world"}}
```

The value `a` sits under `composedA` and `b` sits under `composedB`, instead of both appearing at the top. In the Claude Java SDK, you get that shape by deriving the schema from a class that holds two other classes as fields:

```java
static class A { public String a; }
static class B { public String b; }
static class Composed { public A composedA; public B composedB; }
```

The pattern is called composition, and its output is nested JSON.